# When an abandoned SSH engine ends

If a user stops connecting to a Linux or macOS host, the idle Claude Code engine left there by a Claude Desktop SSH remote session doesn't stay forever. With Claude Desktop 1.52386.0 or later, it ends after the remote server on the host has gone 30 days with no connection from the app. An administrator who wants idle engines gone sooner can shorten that period on a Linux host; otherwise the 30-day no-connection limit applies.